License notifications, admin emails and setup invitations are what Claude looks for in email MCPs when learning about an organization before customizing a plugin. Onboarding docs, tool guides and setup instructions come from document MCPs, and tool mentions, integrations and workflow discussions come from chat/Slack MCPs. These three kinds of knowledge MCP make up the search list in Phase 1 of cowork-plugin-customizer, a skill in Anthropic's cowork-plugin-management plugin.